**Q: Even token counting fails for my Claude Sonnet 5.6 request, complaining about `tool_choice`. I only set it to `any`.**

Forced tool use isn't supported there. `tool_choice: {type: "any"}` and `{type: "tool", name: ...}` both return this 400, on `count_tokens` and Batches as well as ordinary requests:

```
tool_choice: type "tool" and "any" are not supported for this model.
```

The affected models are Claude Fable 5.2/5.1, Claude Mythos 5.2/5.1, Claude Opus 5.6/5.5 and Claude Sonnet 5.6/5.5. Switch to `auto` and say in the prompt which tool to call:

```json
{
  "tool_choice": {"type": "auto"}
}
```

Add `strict: true` when the tool arguments must be schema-valid. Structured outputs are the other option.